**Q: I want better results from Claude Opus 5 on image tasks. My plan is to make it think longer. Is there a cheaper way?**

Give it tools. For vision work on Claude Opus 5, tool use is a more cost-effective lever than thinking alone.

The model's vision performance is strongest when it has tools that let it iteratively analyze, crop, and visually verify its work. With a dense chart, for instance, a cropping tool lets it isolate one region and examine that part. When replicating a UI, a tool for visual verification lets it check the result it produced. Before paying for more thinking, see whether your setup offers Claude Opus 5 those abilities.